**Terminal step (On-Call Kit escalation)**

The terminal step is the entry in the ONCALL.md template of Anthropic's On-Call Kit that says what happens when an escalation also goes unacknowledged. An escalation is the single hand-up to the next handle that follows an unanswered page-severity finding. The template offers three choices: repeat-page via the pager's escalation policy, post to a wider channel (shown as `#wider-channel`), or accept an "unattended until morning" posture. Whichever option is written in, the template expects that the team chose it deliberately.